**A cautious review prompt can hide real bugs**

Telling an automated reviewer to hold back carries a risk when the reviewer is both accurate and literal. Claude Opus 5 fits that description: it catches real bugs at a high rate in each pass, few of its extra findings are false positives, and it might take a line like "be conservative" at face value and surface fewer issues. "Only report high-severity issues" can have the same effect. Request the full list of findings from Claude Opus 5, then narrow it in a separate filtering pass.